Inside a conference-planning tool, a config file hard-codes every document ability and uploaded instruction bundle that Claude can draw on. Teammates add bundles without editing the file, and it is always stale.

Claude Platform can supply the list directly. Agent Skills are folders of instructions, scripts and resources, and the list call returns all Skills available to the workspace, both Anthropic's pre-built ones and the custom ones that the team uploaded. With the Python SDK:

```python
client = anthropic.Anthropic()

for skill in client.skills.list():
    print(f"{skill.id}: {skill.display_name} (source: {skill.source.type})")
```

Each line shows the ID, the display name and where the Skill came from. For a screen that should show only the team's uploads, filter with the `source` parameter:

```python
custom_skills = client.skills.list(source="custom")
```